A lab manager at an engineering school runs three kinds of Linux machines on a network that can't reach `downloads.claude.ai`: Ubuntu 22.04 workstations, a few Arm boards on Ubuntu 24.04, and some Debian desktops. A colleague also asks whether an RPM exists for a separate fleet.

The product for such networks is the offline package of Claude Desktop on third-party (3P). It has the Claude CLI binary and the VM workspace bundle built in, so the app doesn't need to fetch them. On Linux it ships as a `.deb` that supports Ubuntu 22.04 or later, on x64 and on Arm. The workstations and the Arm boards both qualify. The Debian desktops don't, even though the file format is `.deb`, because Debian isn't supported. The colleague's answer is no: there is no RPM package.